**Vaults and memory stores compared (Claude API beta)**

Vaults and memory stores are two top-level resources in the Claude API beta, and each has a child resource nested beneath it: credentials under a vault, memories under a memory store. Braces in a path mark a placeholder for an ID.

At the parent level the two offer the same six operations.

| Operation | Vault | Memory store |
|---|---|---|
| Create | `POST /v1/vaults` | `POST /v1/memory_stores` |
| List | `GET /v1/vaults` | `GET /v1/memory_stores` |
| Retrieve | `GET /v1/vaults/{vault_id}` | `GET /v1/memory_stores/{memory_store_id}` |
| Update | `POST /v1/vaults/{vault_id}` | `POST /v1/memory_stores/{memory_store_id}` |
| Delete | `DELETE /v1/vaults/{vault_id}` | `DELETE /v1/memory_stores/{memory_store_id}` |
| Archive | `POST /v1/vaults/{vault_id}/archive` | `POST /v1/memory_stores/{memory_store_id}/archive` |

The children are created and listed in matching ways. A credential is created with `POST /v1/vaults/{vault_id}/credentials`, and a memory with `POST /v1/memory_stores/{memory_store_id}/memories`. Sending `GET` to either path lists what it holds.

Individual children are addressed by adding their own ID. One credential lives at `/v1/vaults/{vault_id}/credentials/{credential_id}`, and one memory at `/v1/memory_stores/{memory_store_id}/memories/{memory_id}`. On both paths, `GET` retrieves the object, `POST` updates it and `DELETE` deletes it.

Archiving is where the children differ. A credential has its own archive call, `POST /v1/vaults/{vault_id}/credentials/{credential_id}/archive`. Among the memory endpoints, the beta reference lists an archive call for the memory store and none for a single memory.